**Getting an answer with no thinking step on Opus 5 and its successors**

Switching extended thinking off in the Claude API is possible on Claude Opus 5 as long as effort stays at `low`, `medium` or `high`. Combine the switch with `xhigh` or `max` on that model and the response is a 400 error. Claude Opus 5.5, Claude Opus 5.6 and Claude Sonnet 5.6 refuse it with a 400 no matter which effort is chosen. A combination that Claude Opus 5 accepts looks like this in TypeScript, using the `disabled` type:

```typescript
thinking: { type: "disabled" },
output_config: { effort: "high" },
```